`id` values can differ between two copies of one response to a subagent's tool call in Claude Managed Agents (beta). One copy may be on the primary thread (the session-level stream) and the other on the subagent's thread. Recognize them as a single response by comparing `type` and `tool_use_id`, or `type` and `custom_tool_use_id` when the response is a custom tool result. Java writes `tool_use_id` as `toolUseId`, PHP as `toolUseID`, and C# and Go as `ToolUseID`.